**Q: I want my Managed Agents agent to use a memory store. Do I have to write custom tools so it can save and load notes?**

You don't. In Claude Managed Agents, a memory store (public beta as of April 2026) is mounted as a directory under `/mnt/memory/`, and Claude works with it through standard file tools. Those file tools are included in the built-in agent toolset, so give the agent that toolset when you create it. In the Python SDK, define the list and pass it as the `tools` argument of `client.beta.agents.create(...)`:

```python
tools = [
    {
        "type": "agent_toolset_20260401",
        "default_config": {
            "enabled": True,
            "permission_policy": {"type": "always_allow"},
        },
    }
]
```

The store itself is attached separately, through the `resources` array when you create a session.